An empty sidebar despite existing sessions is an expected result in the assistant-ui × Claude Managed Agents quickstart. The likely explanation is that those sessions were made somewhere else, such as the Console or a different quickstart, and the app hides them on purpose. The filtering is done by `ownedSession()`, which every session-touching route calls, and one of its conditions is that the session be tagged `metadata.quickstart="assistant-ui"`.